**How do I take the spending cap off a Managed Agents session completely?**

*How do I uncap a Claude Managed Agents session? Python SDK.*

Call `sessions.update` with `budget=None`. A budget is the enforced cap on one session's list cost, and passing `None` clears it:

```python
import anthropic

client = anthropic.Anthropic()
BETAS = ["managed-agents-2026-04-01"]

uncapped = client.beta.sessions.update(session.id, budget=None, betas=BETAS)
print("budget:", uncapped.budget)  # budget: None
```

Here `session` is your existing session. From that point on it runs with no cap, and its `budget` field reads `None`. Be sure before you send this, because removal is permanent: a budget can only be attached at session creation, so this session can never have one again. If you just need more room, raise `max_list_cost` instead. Budgets use the beta header above and need `anthropic>=0.121.0`.